**Q: We've uploaded a handful of custom skills for Claude and lost track of the IDs. How can we see everything in our workspace?**

The Claude Cookbook notebook "Building custom Skills for Claude" (October 15, 2025) handles this with a Python helper of its own, `list_custom_skills(client)`, which returns the custom skills in your workspace:

```python
my_skills = list_custom_skills(client)
for skill in my_skills:
    print(skill["display_name"], skill["skill_id"])
    print(skill["latest_version_id"], skill["created_at"])
    if skill.get("updated_at"):
        print(skill["updated_at"])
```

Each entry carries the `display_name`, the `skill_id`, the current version in `latest_version_id`, and the creation time in `created_at`. The `updated_at` value is shown only when present, which is why the code reads it with `.get()`. When nothing comes back, the notebook prints that no custom skills were found.